The trade-off of computer use on Claude Platform is generality against speed. Among the common tool patterns it is the most general option, and it is the slowest as well. The cause is that Claude typically needs a new screenshot once each batch of actions is done. Narrower tools are preferred whenever they cover the use case, leaving computer use for situations in which nothing else fits.